**Q: I inherited a Python project where the Claude SDK client has `base_url` set to a host I don't recognize. OK to add `@beta_tool(eager_input_streaming=True)` to the tools?**

Hold off until you know what that host is. `eager_input_streaming` turns off the API's buffering of tool input so fragments stream right away, and the Python tool runner (beta) passes the option through on the tool definition. A custom `base_url` means requests may be going to a proxy or gateway, and such an intermediary may reject the field.

Ask whoever runs that host whether the upstream is the real Claude API. Until that's confirmed, leave the field off; tool input is then buffered and validated per parameter, which is the API's default. The same caution applies to SDK clients in other languages that point at a custom address.